Kwame builds internal tools for an engineering firm and is copying index settings from an older project for a new Claude assistant that looks things up in technical papers. One setting controls how stored vectors are compared, and he isn't sure the old value suits his new embeddings.

That setting is the Pinecone index's metric, and it has to be compatible with the embedding model, the model that turns text into vectors. The Claude Cookbook tutorial "Claude RAG agents with LangChain v1", published March 14, 2024, uses Voyage AI's `voyage-2` model and says the metric can be either cosine or dotproduct. It picks dotproduct. In Python with `pinecone-client==3.1.0`:

```python
from pinecone import Pinecone, ServerlessSpec

pc = Pinecone(api_key="<YOUR_PINECONE_API_KEY>")
spec = ServerlessSpec(cloud="aws", region="us-west-2")

pc.create_index(
    "claude-3-rag",
    dimension=1024,  # dimensionality of voyage-2
    metric="dotproduct",
    spec=spec,
)
```

If Kwame's old value is cosine, it is also compatible with `voyage-2`.